The `transcripts_support` check leads to different actions on each cloud. It shows up as the single object in `error.details.failed_checks` when the Admin API's External Storage attach request refuses the bucket in `transcripts_storage` with a 400 error and `error.details.error_code` `storage_verification_failed`. For Amazon S3, sending the request again doesn't help, and the object's `message` gives the reason. For Google Cloud Storage, do what the `message` says and then resend. External Storage is customer-owned storage in Enterprise Frontier Safeguards (beta).